Ten US cents buys a million tokens read from the prompt cache on one Claude model, one twentieth of the $2 USD that it charges for a million input tokens. Putting those tokens into the cache costs $2.50 USD per million with the 5-minute duration or $4 USD per million with the 1-hour duration, and output runs $10 USD per million. The model with these list prices is Claude Sonnet 5.5. Cache-read prices vary from model to model, so the $0.10 USD rate should not be assumed elsewhere.